Claude Tag, the Anthropic product that adds Claude to Slack channels, gives a faster first reply after its August 13, 2026 update. Claude acknowledges a request in seconds instead of operating silently while it starts up. Anthropic noted a limit on the change: the work itself takes as long as it always did, and what is gone is the silent first minute.